A market research firm has thousands of survey summaries that each need statistics computed by running code. The developer currently loops through them one request at a time. She assumes bulk submission either excludes sandboxed code or charges a different rate for it.

Neither assumption holds. The code execution tool, which lets Claude run Bash commands and work with files in a sandboxed container, can be included in Messages Batches API requests. One current definition of the tool is:

```json
{"type": "code_execution_20250825", "name": "code_execution"}
```

Code execution calls made through the Messages Batches API are priced the same as those in regular Messages API requests. When billed by execution time, that means a 5-minute minimum, 1,550 free hours per organization each month, and $0.05 USD per hour, per container beyond that. Moving the survey jobs to batches leaves her code execution rate unchanged.